# Worked example: from prompt definition to messages in MCP

Prompts in the Model Context Protocol (MCP) are templates that a server makes available in a standardized way, carrying structured messages and instructions for a language model. Clients discover them, retrieve them and customize them with arguments. This example follows one prompt through those stages under specification version 2026-07-28.

**Discovery.** The `prompts/list` result includes an entry whose `name` is `code_review` and whose `title` is "Request Code Review". Its `description` reads "Asks the LLM to analyze code quality and suggest improvements". The `arguments` list has one item, named `code`, described as "The code to review" and marked `"required": true`. The entry also has `icons`, where each icon gives `src`, `mimeType` and `sizes`; this one is an `image/svg+xml` file with sizes `["any"]`.

**Customization.** The client calls `prompts/get`, setting `name` to `code_review` and placing the Python snippet `def hello():\n    print('world')` under `arguments.code`. As with every request, the required `_meta` fields MUST be included.

**Retrieval.** The server returns the resolved prompt:

```json
{
  "jsonrpc": "2.0",
  "id": 2,
  "result": {
    "resultType": "complete",
    "description": "Code review prompt",
    "messages": [
      {
        "role": "user",
        "content": {
          "type": "text",
          "text": "Please review this Python code:\ndef hello():\n    print('world')"
        }
      }
    ]
  }
}
```

Three fields make up the result: `resultType` set to `"complete"`, a `description`, and `messages`. The one message has the `role` `"user"` and a `content` object of type `"text"`. The value that the client supplied for `code` now appears inside the text, after the instruction that the server wrote.